**What an MCP application should show its user about tools**

Someone using an application built on the Model Context Protocol (MCP) should be able to see which server-provided tools the AI model has been given, notice a clear visual signal whenever one of them is invoked, and receive a confirmation prompt for operations. MCP version 2026-07-28 states each of these as a SHOULD for applications. They serve a broader rule motivated by security and by trust and safety: tool invocations SHOULD always be deniable by a person, an arrangement known as keeping a human in the loop.